**Operator service account: the setting and its limits**

**Operator service account**, found on an app's **Client authentication** tab in the Claude Console, designates which service account acts as the app's operator in Linked billing (beta on Claude Platform). A service account is a non-human account in your Claude organization, and your back end calls the Claude API as one. Only the account selected in this setting can bill your linked customers. It also has to be the app's own: an account that already operates another app isn't the one to use.